`--client-id` passes an OAuth app's client ID when you add a Model Context Protocol (MCP) server to Claude Code with `claude mcp add`. If the server uses a public OAuth client, one that has no secret, use `--client-id` without `--client-secret`. The flag applies only to HTTP and SSE transports.

```bash
claude mcp add --transport http \
  --client-id your-client-id \
  my-server https://mcp.example.com/mcp
```